A retailer that Tomás follows has just raised its outlook for the year. His team uses the `earnings-reviewer` agent plugin from Anthropic's `anthropics/financial-services` repository, and he wonders what to type so that the forecast refresh begins.

The plugin's `model-update` skill, a set of instructions for updating a financial model with new data, is meant for three moments: after earnings, after guidance updates, or when assumptions need refreshing. Guidance is a company's own forward outlook, so Tomás's case is the second one.

The skill's description lists the phrases that trigger it:

- "update model"
- "plug earnings"
- "refresh estimates"
- "update numbers for [company]"
- "new guidance"
- "revise estimates"

For Tomás, "new guidance" fits most closely. He could also write "update numbers for" followed by the retailer's name.